**To save a manual step, I was going to read our organization UUID out of a Compliance API response and feed it to `axt-verify --org`. Any downside?**

Yes: those responses are the data you are checking, so the UUID must not come from them. Copy it from the Claude Console instead.

The value matters because `axt-verify`, the verifier for the Access Transparency transparency log (in beta), uses it to work out which log is yours. Each organization's log has a fixed origin string, `axt.anthropic.com/<your organization UUID>`, and that origin is the first line of every checkpoint, the signed statement committing to all entries so far. `axt-verify` derives the expected origin from `--org` and rejects any checkpoint whose origin line is different.